**Quick eligibility check: is HIPAA status decided feature by feature in Claude Managed Agents? If we drop the advisor and workflows and keep plain subagents, does that qualify?**

No. Managed Agents is not eligible for HIPAA, and that status applies to all of its sub-features. Multiagent orchestration (beta), which lets one agent coordinate with others in a session, is one of them.

Trimming the `multiagent` block therefore changes nothing. An agent that only delegates to subagents has the same status as one that starts workflow runs or consults an advisor model. Removing multiagent orchestration altogether doesn't help either, because the remaining Managed Agents sub-features are also ineligible. The exception for self-hosted Managed Agents under Legacy ZDR concerns zero data retention, and no such exception is listed for HIPAA.